A dashboard for cron-driven agent jobs in Claude Managed Agents (beta) has two kinds of news to display, and webhooks push both, so no polling loop is required. News about a scheduled deployment's lifecycle (creation, update, pause, unpause, archiving, deletion) arrives as `deployment.*` events. News about each scheduled firing (start, success, failure) arrives as `deployment_run.*` events. The dashboard has one gap to account for: a run triggered by hand with `client.beta.deployments.run(id)` writes a run record but sends nothing in the `deployment_run.*` family.